Before her team's afternoon meeting, the administrator at a solar panel installer has to explain three things about a flagged quote-drafting agent: what it did, what proves it, and what should change. Her plan was to piece those answers together from her own notes.

An expanded risk detection finding in Claude Managed Agents already answers each question. A finding is the report on a flagged agent's behavior, and it has three parts:

- **What Claude found** describes the act.
- **From the transcript** shows the evidence.
- **What to do** recommends a fix.

She expands the finding, compares the description with the excerpts under **From the transcript**, and brings the recommendation under **What to do** to the meeting.